Any Claude Desktop data on a new computer is overwritten when an IT administrator copies your data over from the old one. For that reason, hold off on using Claude on the new machine until the copy is made. This administrator copy is the route for Claude for Government users whose organization doesn't permit the self-service move, the zip file export and import between computers.